**First connection to an unrecorded SSH host in Claude Desktop**

A user who connects to a host whose key the device has no record of may see a fingerprint and a question about trusting the key. Claude Desktop does this for connections made by the OpenSSH client, provided it can display a prompt and the user's SSH configuration doesn't already accept new keys without asking. The Microsoft Store app, for example, can't ask about such a key. A key that the user accepts ends up in the user's `known_hosts` file.